**Q: Does every tool call really need its own trip back through the model? I've always treated that as unavoidable with Claude.**

It is avoidable. Programmatic tool calling on Claude Platform lets Claude invoke your tools from code that runs in the code execution container. The calls are made by that code, which replaces the pattern of one model round trip per call.

Picture a task that needs inventory counts for many warehouses. Under the familiar pattern, the model is involved again for each lookup. With programmatic tool calling, Claude can call your inventory tool from code in the container instead. The tools are still yours; what changes is where the calls originate.